**Champion Kit and file writes**

The Champion Kit plugin's instructions say to ask before writing a file, such as a `CLAUDE.md` line, a skill or `ai-maturity-report.html`. That request comes from the plugin's instructions, and it is not enforced in every mode: in auto mode or accept-edits mode, Claude Code itself won't stop the write. Its README recommends Manual mode for anyone who wants a prompt for every write.